# Comparison: Claude API features that qualify for ZDR but not for HIPAA readiness

Eligibility for one Claude API arrangement says nothing certain about the other. Zero data retention (ZDR) keeps prompts and responses from being stored at rest after the response returns, except where needed to comply with law or combat misuse. HIPAA readiness permits retention, with safeguards for protected health information (PHI), and serves as an alternative to ZDR for organizations that handle PHI. Those organizations don't need both, but the two feature lists differ.

Three features show the gap. Each is eligible under Legacy ZDR and the beta EFS ZDR (Enterprise Frontier Safeguards), and none is HIPAA eligible.

- **Context editing.** The `context_management` parameter on `/v1/messages` performs tool use clearing and thinking clearing, with edits applied in real time.
- **Async tools.** These requests use the wait tool or `status: "running"` tool results. They bring no storage of their own when no message thread is involved. On a thread, which is not ZDR eligible, the thread's retention covers the whole conversation, including calls still running.
- **OpenTelemetry export.** A span inherits the ZDR eligibility of whichever feature produced it. HIPAA organizations can export metadata. SDK spans travel straight from your environment to your exporter, and once delivered, the data sits outside Anthropic with the service you chose, under that service's retention and access controls.

For a HIPAA-enabled organization, the rule for all ineligible features is the same: keep PHI out of them. Some such requests return a `400` error. Others complete normally, and the feature still remains outside HIPAA readiness.